**MCP extensions open to real use but still changing**

Real usage is welcome for a Model Context Protocol (MCP) extension at a certain stage even though its protocol isn't fixed. Any change can still be made. Breaking changes should seldom happen, and those that do happen get documented. The way into this stage is an Extensions Track SEP, a SEP being a numbered MCP proposal. In the extension lifecycle of Experimental, Beta and Stable, this stage is Beta.